`allowedChannelPlugins`, the managed-only Claude Code setting listing the channel plugins that may push messages into sessions, is an array whose entries take two forms. An entry can be an object with `marketplace` and `plugin` strings, or a `"plugin@marketplace"` string that Claude Code treats as the equivalent object. These two entries mean the same:

```json
{ "marketplace": "claude-plugins-official", "plugin": "telegram" }
```

```json
"telegram@claude-plugins-official"
```

The string form requires Claude Code v2.1.267 or later. Earlier versions reject the entire `allowedChannelPlugins` value if it contains a string entry.